A 400 error starts appearing in a home-renovation estimator, always right after the user switches from kitchen to bathroom work. At that moment the app rewrites a materials tool's definition and resends the conversation, including Claude's earlier thinking blocks (the reasoning content from previous responses).

On models with preserved thinking in the Claude API, editing the tools, the system prompt or an earlier message invalidates the thinking blocks that come after the edit. Modifying a tool definition is such an edit, and so is adding the web search tool. A request that sends those invalidated blocks back can get a 400 error.

To avoid it, the estimator should change tools or instructions by appending a message instead of altering what was already sent. Editing the definition also invalidates the entire prompt cache: tools, system and messages.